**Moving forward and backward through organization members**

Paging through an organization's members in the Claude API works by naming an object's ID as a reference point. To get the results that directly follow that object, the caller sends its ID as the string query parameter `after_id`. To get the results that directly precede it, the ID goes in `before_id`. This cursor pagination is how the beta List Users endpoint, `GET /v1/organizations/users`, moves between pages.